**Worked Example: Two Dinners and the Resy Plugin for Claude**

Consider a person in the United States with two meals to arrange. One is dinner tonight, decided on short notice, and the other is a celebration later in the month. The Claude marketplace listing for Resy names both kinds of occasion, a last-minute dinner and a special night out, as cases the plugin serves.

1. **Check the location.** According to its listing, Resy is for discovering and booking restaurant reservations across the United States, so both meals fall within the area it describes.
2. **Add the plugin.** The person visits claude.com/marketplace/plugins/resy, where Resy appears under the tagline "Find and book restaurants instantly," and follows the "Add to Claude" link.
3. **Describe the meal.** The listing's instruction is "Just share what you're looking for." For tonight, that means saying that a table is wanted this evening. For the celebration, it means describing the night out the person has in mind.
4. **Browse.** The listing says that users can then instantly look through top restaurants.
5. **Check availability.** Resy's listing describes availability as real-time, which bears most directly on tonight's dinner, where the question is which tables are open now.
6. **Book.** The last step is securing a table, which the listing says takes seconds.

The listing describes one sequence for both occasions: share the request, browse, check availability and book. What differs between the two dinners is the request that the person shares at the start.